After Claude edits files in a Claude Desktop Code tab session, you may see it capture screenshots and look for errors before finishing its reply. It is confirming that the changes work, and it does so without being asked because the behavior is enabled by default. The feature is called auto-verify, and its key in the preview configuration file `.claude/launch.json` is `autoVerify`.